**Is there a way to build a WordPress site just by chatting with Claude?**

Yes. The Claude marketplace lists a WordPress plugin at claude.com/marketplace/plugins/wordpress-com, under the tagline "Build & publish with WordPress". Its listing says the plugin lets you build and manage WordPress sites through a conversation. Building means describing what you need and getting a complete site, while managing means working on a site that you already have. The listing page carries an "Add to Claude" link, and you set up the connection by authenticating through WordPress.com.